Fatima develops a video app for remote property tours. Agents join from many different machines, and she would like to learn what a given machine can handle before she shows a "high definition" button.

For the Zoom Video SDK, the Zoom plugin's HD Video Resolution guide in Anthropic's knowledge-work-plugins repository checks device support with `getVideoCapabilities`:

```javascript
// Check if device supports HD
const capabilities = await stream.getVideoCapabilities();
console.log('Max resolution:', capabilities.maxResolution);
console.log('HD supported:', capabilities.hdSupported);
```

The call is awaited and returns an object, from which the guide reads two fields. `hdSupported` tells whether the device supports HD, and `maxResolution` gives its maximum resolution. Fatima can read both and display her button only when HD is supported. Device support is one condition among several, because the guide also ties HD quality to container size, bandwidth, SharedArrayBuffer support and concurrent stream limits.